**I assumed citations were on automatically once Claude reads a PDF from the Files API. Is that right?**

No, you enable them in the content block. A PDF or text file uploaded through the Claude Files API is referenced in a Messages API request with a `document` block, whose `source` has type `file` and holds the `file_id`. Three more fields are optional: `title`, `context` and `citations`. Setting `citations` to `{"enabled": true}` is what enables citations.

```json
{
  "type": "document",
  "source": {
    "type": "file",
    "file_id": "file_011CNha8iCJcU1wXNR6q4V8w"
  },
  "title": "Warehouse handbook",
  "context": "Onboarding material for new staff",
  "citations": { "enabled": true }
}
```

All three optional fields sit beside `source` at the top level of the block. A block with only `type` and `source` is also valid.